**Small print that vanishes in large scans**

An architecture firm's internal tool sends full-size floor plan scans to Claude over the Claude API and asks where each room label sits. Tiny labels come back misread, and the reported positions drift.

The cause can be automatic resizing. Each model has a maximum long edge and visual-token count: 2,576 px and 4,784 tokens for Claude 4.7 and later models, and 1,568 px and 1,568 tokens for all others. An image over either limit is downscaled, which can make lettering harder to read.

The developer can resize the scans beforehand, crop them, or do both. Because this tool depends on coordinates, a silent resize is also unwelcome. Marking the image block with `"oversized_image": "error"` through its `transformations` field makes the API reject an oversized image with an error, so the tool can catch it and prepare a smaller version.